The Compliance API lets an organization on the Enterprise plan delete a Claude Tag session by its ID, and the session's transcript is deleted with it. A session is one Slack thread's, channel's, or direct message's work with Claude, and its transcript is the record Anthropic stores of that work. The organization must have the Compliance API enabled to make the call. The endpoint that deletes sessions is in beta.